`"include"` is one of three values of `workspaces.type` on a Claude API telemetry destination (beta), alongside `"all"` and `"exclude"`. A destination of this type works from a list: it covers the workspaces named on that list and nothing else. Any workspace absent from the list sends no OpenTelemetry spans to this destination. The returned variant is `BetaTelemetryDestinationWorkspacesInclude`, with `type: "include"`.